**Claude Managed Agents: is the 300 per minute cap also what I get for listing and streaming?**

No. The 300 requests per minute figure belongs to create endpoints, such as those for agents, sessions, and environments. Read endpoints in Claude Managed Agents, for example retrieve, list, and stream, have a higher limit of 1,200 requests per minute. That number is for your organization as a whole rather than for a single agent or session, so a status dashboard and a monitoring job in the same organization count against the same 1,200. The read limit is also separate from the Messages API rate limits, which are measured in requests, input tokens, and output tokens per minute for each model class.